**Must an MCP SDK ship extensions in its beta?**

A maintainer of a Tier 1 Model Context Protocol (MCP) SDK is not obliged by the pre-release beta to implement extensions or experimental features; the beta's coverage is limited to what the SDK tiering policy requires. For a maintainer whose SDK sits outside Tier 1, taking part is encouraged, and the SDK's existing tier commitments keep applying. These limits define the scope of the SDK beta milestone, which falls 1.5 months before a specification release under SEP-3398, the MCP process proposal accepted 2026-10-14.